# Code review: the `edit_document` tool (MCP Python SDK, version 1)

The function under review is a find-and-replace tool on a Python MCP (Model Context Protocol) server. Here `mcp` is a `FastMCP` server and `docs` is an in-memory dictionary of document IDs and contents.

```python
from pydantic import Field

@mcp.tool(
    name="edit_document",
    description="Edit a document by replacing a string in the documents content with a new string."
)
def edit_document(
    doc_id: str = Field(description="Id of the document that will be edited"),
    old_str: str = Field(description="The text to replace. Must match exactly, including white space."),
    new_str: str = Field(description="The new text to insert in place of the old text.")
):
    if doc_id not in docs:
        raise ValueError(f"Doc with id {doc_id} not found")

    docs[doc_id] = docs[doc_id].replace(old_str, new_str)
```

**Parameters.** The tool requires three inputs: the document ID, the text to find and the replacement text. Each has a `Field(description="...")` from `pydantic`, and those descriptions help Claude understand how to use the tool. Keep them.

**Exact matching.** The edit relies on Python's built-in string `replace` method, so `old_str` has to match the document character for character, whitespace included. An extra space in `old_str` is enough to miss the target. The description of `old_str` states this rule, which puts the constraint in the metadata that Claude gets.

**Unknown IDs.** The guard at the top raises a `ValueError` when the requested document does not exist. A plain Python exception is the natural way to handle errors in an SDK tool, so this check needs no change.

**Side effect.** The last line assigns the result back to `docs[doc_id]`, modifying the document in place within the dictionary.